**Claude Desktop crashes at launch with graphics glitches, and I installed it from the Microsoft Store, so I can't add command-line flags. Any way around that?**

Yes. Claude Desktop v2.110.0 (2026-09-15) added a `chromiumFlags` setting in `claude_desktop_config.json` that holds GPU-related switches such as `--disable-gpu`. The app applies those switches before graphics start up, which is what lets them help with GPU driver crashes and rendering issues that happen on launch. Because the switches live in the configuration file, they also work on Microsoft Store installs, where command-line flags cannot be passed. Make sure you are on v2.110.0 or later, then put the switch you need under `chromiumFlags`.